Pasted text and voice text travel with a member's message and can be stored before the AI security server responds. So can a plain text or code file that the Claude app reads itself, which is usual in the unified Claude experience. Inference hooks file checks (beta, Claude Enterprise) skip this text, and a deny on any uploaded copy might leave the text unblocked. Only a prompt check can see it, and for a long text perhaps just part or none of it. The setting to keep on is **Check prompts and tool calls**.